Before relying on reasoning carried over from prior turns, find out whether your model ties each thinking block to the content that came before it. Claude Haiku 5.5 does, along with two versions each of Sonnet (5.5 and 5.6), Opus (5.5 and 5.6), Fable (5.1 and 5.2), and Mythos (5.1 and 5.2). Together they form the complete set of Claude models with preserved thinking. A given cloud may carry only part of it; Amazon Bedrock (not bedrock-runtime), for example, lists four.